At a video streaming company, Viktor maintains a large Terraform configuration and finds himself pasting the same beta opt-in value into dozens of blocks. He would prefer to state it once.

The Anthropic Terraform provider has an optional provider-level `betas` argument for this. It is a list of strings, and the provider sends those values in the `anthropic-beta` header for every resource and data source that has a `betas` attribute.

The values are additive. They are sent in addition to whatever a resource or data source lists in its own `betas` attribute, so they don't replace it. Viktor moves the shared value into his `provider "anthropic"` block and keeps only the values specific to one resource in that resource's block. The setting covers just those resources and data sources that have a `betas` attribute.